A team planning a scheduled job that pulls Claude Code usage every day, paging through records for many users, doesn't need to budget for those requests. Fetching the metrics costs nothing, because calls to the Claude Code Analytics API are free. What the job does need is Admin API credentials, such as a Console Admin API key or an access token with the `org:admin` scope.